# Briefing: How `validate-plugins` Handles External Plugins

**Subject.** Step 30 (cli-external) of the `validate-plugins` action in anthropics/claude-plugins-community, which checks marketplace entries whose plugin lives in another repository.

**Core behavior.** The step clones each external plugin at the SHA pinned in its entry. What follows depends on the manifest:

- An entry with a `plugin.json` is checked by `claude plugin validate` at full CLI strictness, which means extra keys fail.
- A skills-only entry marked `strict:false` that lacks a `plugin.json` is validated against a synthesized minimal manifest, mirroring how the marketplace loads it, and does not fail for the absence.

**Network settings.** `allowed-hosts` is the allowlist of clone hosts that guards against SSRF (server-side request forgery), and its default is `github.com gitlab.com bitbucket.org`. Each plugin's clone and validation is limited by `external-timeout-secs`, 120 seconds by default. The optional `npm-registry` input points to an internal npm mirror.

**Exemptions.** Invariant I5 is the policy rule that requires a SHA on external sources, and two inputs relax it by plugin name:

- `sha-exempt` lets named plugins leave out `source.sha`. Malformed SHAs still fail, and the same list belongs on the `bump-plugin-shas` action.
- `command-exempt` lets named plugins use a `{"source":"command"}` source. Those names skip both I5 and step 30, but under I9 their `source.command` must be plain space-separated words of `[A-Za-z0-9._/=:-]`. A command source that is not listed still fails.

**Drift.** On PRs, step 30 sees only changed entries. A scheduled nightly run with `validate-all-external: "true"` and `skip-local-folders: "true"` scans every external entry and detects repos that were deleted or force-pushed past their pinned SHA.